# Which Ruby Helper Type Fits This Field? A Decision Guide

The Claude Ruby SDK describes a structured outputs schema (the JSON schema that a Claude API response must match) as an `Anthropic::BaseModel` subclass. Structured outputs is a stable feature. A plain `String` or `Float` covers simple fields. For anything richer, ask three questions.

**Does the field hold several values of one type?** Choose `Anthropic::ArrayOf[T]`, the typed array. If the count matters, write `min_items:` and `max_items:` as keywords of the `required` or `optional` call. `ArrayOf` takes the element type, and the array-level limits do not belong on it.

**Is the value one of a few known options?** Choose `Anthropic::EnumOf[:a, :b]`. The field is then constrained to the values listed.

**Can the value be of more than one type?** Choose `Anthropic::UnionOf[T1, T2]`. In the JSON schema, the union appears as `anyOf`.

An enum and a union are easy to confuse: the first lists permitted values, and the second lists permitted types.

A hiking itinerary uses all three:

```ruby
class Stop < Anthropic::BaseModel
  required :place, String
end

class Itinerary < Anthropic::BaseModel
  required :stops, Anthropic::ArrayOf[Stop], min_items: 3, max_items: 5
  required :difficulty, Anthropic::EnumOf[:easy, :hard]
  optional :distance, Anthropic::UnionOf[Float, String]
end

message = client.messages.create(
  model: Anthropic::Model::CLAUDE_OPUS_5_6,
  max_tokens: 1024,
  messages: [{ role: "user", content: "plan a day hike" }],
  output_config: { format: Itinerary }
)

message.parsed_output
```

The request to Claude Opus 5.6 looks the same whichever helpers the class contains. The top-level class goes in `output_config: { format: ... }`, and the typed `Itinerary` object comes back from `parsed_output` on the message.